# Design note: who controls what in a Claude Code plugin hint

The `<claude-code-hint />` tag lets a CLI or SDK, on detecting that it runs inside Claude Code, write one line to stderr that suggests a plugin. The tool can only suggest. Claude Code and the user decide the rest.

**The marketplace limits what can be suggested.** Hints work for plugins in `claude-plugins-official` or in another marketplace with one of Anthropic's official marketplace names. A plugin listed only in the community marketplace, `claude-community`, cannot use them.

**The model does not read the tag.** Before Bash or PowerShell tool output reaches the model, Claude Code deletes the hint line. The deletion does not depend on the tag being understood: a line with an unrecognized `v` (protocol version) or `type` (hint kind) is removed as well. What the user may get is a one-time install prompt.

**Claude Code validates the target.** The `value` attribute identifies the plugin as `name@marketplace`. A prompt requires that Claude Code finds this plugin in its local copy of an official marketplace, that the plugin is not installed yet, and that no policy blocks it.

**The user makes the decision.** The **Plugin recommendation** dialog offers three answers:

1. **Yes, install** adds the plugin at user scope.
2. **No** declines it.
3. **No, and don't show plugin installation hints again** ends hint prompts for that user.

Leaving the dialog unanswered for 30 seconds is treated as **No**.